# Briefing: Managed Agents Features Inside the Research Desk

The Research Desk workshop app in anthropics/cwc-workshops uses several Claude Managed Agents features around its filing analysts, the agents that each study one ticker's SEC filings.

**Skills API.** A custom Skill, `skills/edgartools/SKILL.md`, teaches the agents the API of the `edgartools` library. The app uploads it via the Skills API at provision time and attaches it to the analyst agents.

**Environments.** The agents work in a cloud container where `edgartools` comes preinstalled. Networking there is limited to SEC and package hosts.

**Sub-agents (multiagent).** A financials extractor and a risk analyst are the two specialists that each analyst coordinates.

**Outcomes.** Every analysis runs as a `user.define_outcome`, and the rubric it runs against is `prompts/analyze_rubric.md`.

**Session outputs.** An analyst writes a file named `scorecard.json`. The server downloads these files, validates them and tabulates them, and the web console offers a scorecards table with CSV.

**Memory stores.** Notes about individual companies sit under `/companies/<TICKER>/…`, and memos sit under `/memos/…`. The store is shared by every session and persistent across runs. The head of research, the agent the user chats with, reads this desk memory and sends out analysts where fresh work is needed.

**Deployments.** The weekly desk memo is built on Managed Agents Deployments and appears in the console's Deployments tab. The workshop's README labels Deployments a research preview.